Kwame has just inherited a university department's link-shortening account from a colleague who retired. Before touching anything, he wants to learn who he is signed in as, how the account is arranged, and which links sit where.

The Bitly plugin for Claude lists six tools whose names refer to users, organizations and groups. `get_user` and `get_organizations` name the person and the organizations. `get_groups` and `get_group_details` name the groups. For the links inside a group, the list has `get_group_short_links` and a sorted counterpart, `get_group_short_links_sorted`.

Organizational management is one of the areas that the Bitly plugin's Claude marketplace listing says its tools span, together with link creation and analytics. Kwame can therefore survey the inherited Bitly setup directly from Claude, working from the user down to the links in each group.